In canva-creator, the campaign-executing skill of Anthropic's Small Business plugin, a tool added through `build-connector` gets no special status. Once the connection exists, it joins the skill like any other optional connector. The skill's approval gates apply to it as well. These are the rules that keep the owner in control, such as staging every HubSpot post as `SCHEDULED` rather than publishing it, so the owner controls go-live.